New parsing code in a used-car inspection app does not match what comes back from the app's file requests to Claude Platform. The requests succeed, so nothing shows in the error log, yet the responses have an older layout than the developer expected.

A leftover line in the shared HTTP wrapper explains it:

```
anthropic-beta: files-api-2025-04-14
```

`files-api-2025-04-14` is the old beta header of the Claude Files API. That API is now out of beta and needs no beta header. Requests that still send the old one keep working, but they receive the old beta response shapes. Removing the line stops the app from asking for them, and any code written against the beta layout deserves a check.

One Files API call still needs a different header: filtering `files.list` by `scope_id` for a Claude Managed Agents session requires `managed-agents-2026-04-01`.